"If the agents write the code this fast, why is the release date still so far off?" A program director overseeing a critical banking system has heard this from executives more than once.

Anthropic's forward deployed engineers address it in their September 2026 article "How to prepare for AI-driven code modernization projects." By their account, modernizations once scoped as multi-year, all-hands efforts can now finish in months or weeks, but the organizational work on either side often stays the same. Every change to a critical banking system must still go through change management, review and approval, because regulators, auditors and the business require it. Those processes make the system trustworthy, and they were built assuming a human wrote each change and a human would review each diff. When agents speed up the writing, the bottleneck shifts from producing changes to mobilizing the organization around them.